**Reviewer's checklist for tables in an S&P Global tear sheet**

The S&P Global plugin in the anthropics/financial-services GitHub repository advises users to always verify LLM-generated outputs for correctness. Its tear-sheet skill, which has Claude build a Word company profile from S&P Capital IQ data, sets rules that a reviewer can test line by line.

**Periods and dates**

1. Is the fiscal year end or reporting period noted? The skill forbids assuming that the calendar year equals the fiscal year.
2. Do stock prices, market cap and other market data carry an "as of" date?
3. Are different reporting periods labeled distinctly? FY2023 revenue beside LTM (last twelve months) EBITDA needs a separate label for each.

**Segment tables**

4. If revenue is shown by segment, do the segments sum to total revenue within rounding tolerance? When they don't, the skill has the total row left out so that inconsistent math is not published.
5. Was each segment's "% of Total" computed against consolidated total revenue as reported on the income statement? The sum of segment revenues is the wrong denominator, because intersegment eliminations often make that sum larger than consolidated revenue. Using the consolidated figure keeps the percentages aligned with the total revenue shown elsewhere in the document.
6. Do "% of Total" columns sum to about 100%?

**Valuation**

7. Where the document shows both EV (enterprise value) and an EV/Revenue multiple, does EV divided by revenue approximately equal the stated multiple?

Items 1 to 3 and item 5 come from the skill's Data Integrity Rules, which override its other instructions. Items 4, 6 and 7 are arithmetic checks that Claude is told to enforce while calculating derived metrics.